A product manager, Leila, wants to know how much her team's support-triage plugin improves results. She opens the summary from the latest test run and finds that one case shows dashes where the comparison numbers should be.

The summary comes from Claude Code's `claude plugin eval`. In a two-arm run, each case runs with the plugin and also without it, as the no-plugin baseline. The `W/OUT` column reports the baseline, and `Δ` compares the plugin's runs against it. When a run ends on an API error, meaning the API answered its last request with an HTTP error such as a rate limit, the affected case prints `—` for both `W/OUT` and `Δ`.

Leila's team finds the cause after `error:` at the end of the run's progress line, or in the run's `error` field under `--json`, resolves it, and runs the suite again.